A developer at an auto parts distributor maintains three Claude API jobs: a nightly total across hundreds of invoice pages, a troubleshooting chat where each diagnostic step depends on the last reading, and a stock check that makes two quick lookups. He wants to know which would run faster if the model scripted its tool calls.

That feature is programmatic tool calling: the model writes one script that makes all the calls from a code execution container and reads only what it prints. It pays off on jobs with many calls or large results, so the invoice total fits. He should skip it for troubleshooting, where the model needs to read each result before choosing the next call. He should also skip it for the stock check, which makes only a few calls with small results and would still pay the fixed overhead of starting the container and writing the script.